Building "the world's first omni-jurisdictional legal database" is the stated ambition of one plugin offered for Claude. That plugin is Legal Data Hunter, and its Claude marketplace listing says that it is trying to build such a database, wording that describes an attempt still under way rather than a completed achievement.